**Matching batch results to the original requests**

*I zip my input list with the output of a Claude Message Batch, since result number one should belong to request number one. Safe?*

No. The Message Batches API can return results in any order, and that order may differ from the one you used when creating the batch. With just two requests, `my-second-request` can come back ahead of `my-first-request`. Always pair them through `custom_id`, the unique identifier you set on each request, which is repeated on its result. In the Python SDK:

```python
client = anthropic.Anthropic()

inputs = {
    "my-first-request": "Hello, world",
    "my-second-request": "Hi again, friend",
}

for result in client.messages.batches.results("msgbatch_01HkcTjaV5uDC8jWR4ZsDV8d"):
    print(inputs[result.custom_id], result.result.type)
```

The dictionary lookup finds the right input no matter where the result falls in the stream.